Logging to stdout is safe in one kind of Go Model Context Protocol (MCP) server and fatal in the other. Where replies go out as HTTP responses, text on standard output leaves them untouched, and for that reason stdout logging is fine in an HTTP-based server. A STDIO-based server gets no such allowance: writing to stdout there damages its JSON-RPC messages, which is why `fmt.Println()` and `fmt.Printf()` are banned for that type.